# Checklist: self-hosted workers and custom tools under Managed Agents async tools

Use this list when a Claude Managed Agents session has async tools enabled and tool calls execute on your side, through a self-hosted worker or your own client code. With async tools, the agent's scripts make calls while the agent goes on working.

**Isolate cloud credentials.** A script able to use the worker's AWS or Google Cloud credentials can confirm its own tool call. Run calls in a place with no access to those credentials or to the cloud metadata server.

**Withhold Claude credentials.** A Developer API key or a Claude API access token also lets a script approve itself. Keep both away from the agent.

**Fit each tool to its time limit.** A custom tool gets 325 seconds when `EnvironmentWorker` or the session tool runner serves it, and `bash` gets about 5 minutes. Move anything longer to a custom tool answered by your own code without those helpers, which has no limit.

**Don't count on a close to cancel the action.** The server can close a call by writing an error result for it, yet a self-hosted worker can still run that closed call.

**Check before starting.** In your own client, skip any call that already has a result or whose thread has terminated. For subagent calls, a copy of the closing result usually lands on the primary thread's stream and can arrive before the call's own event.

**Check again before irreversible steps.** Your code isn't stopped when the server closes a call. A long-running custom tool should look for a result ahead of each step that can't be undone, such as a deploy that follows a build.